A data engineer has been asked to load her company's Claude activity record into a warehouse table and needs to define the columns before the first file arrives. The file is the audit log export, available for Claude Enterprise organizations only, and it has nine columns:

- `created_at` (datetime): when the log was written.
- `actor_info` (`dict[str, Any]`): information on the actor, if available.
- `event` (`AuditEventType`): the type of event.
- `event_info` (`dict[str, Any]`): other relevant information for that event type.
- `entity_info` (`dict[str, Any]`): the entity affected by the event, if relevant.
- `ip_address`, `device_id`, `user_agent` and `client_platform` (each `str | None`): filled if available.

She should let the last four columns accept empty values, and she should store `event_info` in a flexible form, because its contents depend on the event type.